To let Claude recognize that a request for a pivot table or a chart belongs to a spreadsheet-focused Agent Skill, the author replaces general words with concrete actions and trigger terms. `Does stuff with files` fails that test, and so does `Processes data`: each is too vague. A version that works names what gets done and which inputs signal it:

```yaml
description: Analyze Excel spreadsheets, create pivot tables, generate charts. Use when analyzing Excel files, spreadsheets, tabular data, or .xlsx files.
```

The example is the `description` field of an Excel Analysis Skill.